To follow a Claude Code session's uncommitted changes while work goes on, a person can open a pane next to the transcript that lays out the changes one file at a time, hunks included. Its contents update as Claude runs commands and edits files. The command that opens this pane is `/diff`, and it comes from the built-in mod named `diff`, whose code sits in `mods/diff` of the anthropics/claude-code repository.